A two-person startup is making a Windows app for remote music lessons. They just need teacher and student to see each other clearly, and neither wants to write code that converts video frames by hand.

The Zoom Video SDK for Windows offers two ways to render video: the Canvas API and the Raw Data Pipe, which delivers YUV420 frames for the app to render itself. The Zoom plugin's video-sdk/windows skill recommends the Canvas API for most use cases. With it, the SDK draws directly to the application's HWND (window handle), and no YUV conversion is needed.

The skill credits the Canvas API with optimized, hardware-accelerated rendering, no artifacts, simple code (3 lines to subscribe), better performance because CPU-intensive YUV conversion is avoided, automatic scaling when the window is resized, and built-in aspect ratio handling.